Two Claude Code sessions have been replying back and forth for a long stretch while Aisha, a technical writer, makes coffee: one drafts release notes, the other reviews them and answers. When she returns, the exchange has stopped, and the drop notice ends with `a relay loop between sessions was cut`.

That reason means the cross-session message, a message Claude sends to another of your sessions, continued a long chain of replies that can be cut off, such as a chain that includes a session beyond this machine. The recipient's inbox discarded it, so she should assume the reviewing session never saw it.

To get the work moving again, Aisha types the next instruction into one of the sessions herself, for instance "Send the revised draft to the review session." A message Claude sends in response to her own prompt begins a new chain rather than extending the one that was cut.